To bring data from The Economist's Trump tracker into Claude, one marketplace plugin offers exactly one tool. The plugin's listing says it returns the latest figures on the president's popularity and analyses trends where time-series data are available. The plugin is The Economist - Graphs, and the only entry under its Tools heading is `economist_trump_approval_tracker`.